**We want a Bundle on an entire Slack workspace instead of one channel. Which Terraform argument names the workspace, and what happens if we change it later?**

Use `slack_workspace_id` on the `anthropic_beta_claude_tag_bundle_target` resource of the Anthropic Terraform provider. It is an optional String that identifies the Slack workspace to attach the Bundle to, and its value starts with `slws_`. The resource's required `type` argument has a corresponding value, "slack_workspace", alongside "slack_channel".

A later change to `slack_workspace_id` is not applied in place. Terraform replaces the resource, meaning that it destroys the existing attachment resource and re-creates it with the new workspace identifier.